**Terraform refuses to destroy my `anthropic_beta_bedrock_agent`. Why?**

Deletion protection is on by default. The `anthropic_beta_bedrock_agent` resource in the Anthropic Terraform provider has a Boolean argument, `deletion_protection`, that defaults to `true`. While it is `true`, Terraform will neither destroy nor replace the agent. Destroying or replacing a Managed Agents agent on Amazon Bedrock archives it.

Getting past the guard takes two steps, in order. First set the argument to `false` and apply that change:

```terraform
deletion_protection = false
```

After that apply has gone through, run the destroy or make the change that forces replacement. Editing `execution_identity` is one such change, because that argument cannot be updated in place.